# Worked example: three events queued at `requires_action`

A research assistant runs on Claude Managed Agents (beta, header `managed-agents-2026-04-01`) in a session with async tools. The session is at `requires_action`, with calls that the application still has to answer. The application batches outgoing events to save requests, and its queue holds a `user.interrupt`, a `user.define_outcome` and a `user.message`.

**Attempt 1: all three in one request.** The API returns a 400. At `requires_action`, a request with a `user.message` event can't also carry a `user.interrupt` event or a `user.define_outcome` event.

**Attempt 2: the outcome is held back.** The request now has the interrupt and the message, and it still gets a 400. An interrupt has to be sent in its own request.

**Attempt 3: the interrupt is held back instead.** The message and the outcome travel together, and the result is another 400. The fix for this pairing is about order: the application answers the calls before it defines an outcome.

The team changes the batcher with two rules for a session at `requires_action`:

- A `user.interrupt` always gets a request to itself.
- A `user.define_outcome` waits until the calls are answered.

Days later, a request containing only a `user.message` event fails with a 400 as well. Batching can't be the cause, since nothing accompanies the message. This session has reached its budget, which was set to "500". The amount is in cents, so that value is $5. Raising the budget or removing it fixes the error.